For manual entry of on-chain wallets, the tres-wallets-upload skill in the TRES Finance plugin for Claude Code tells Claude not to render an HTML widget. Claude asks for plain text instead, one wallet per line:

```
Name | Address | Network | Tags (optional)
```

A user who is unsure of a network name can type it as best they can, and Claude fuzzy-matches it to the correct `ParentPlatform` value, the TRES schema's enum of platforms.